**`mcp-proxy` has "proxy" in its name, so that's where the corporate proxy address goes, yes?**

No. `mcp-proxy` is the tunnel stack's own proxy, and your network's forward proxy isn't configured there. In a Claude Enterprise MCP tunnel on Docker Compose, the address goes on two services only. `tunnel-client` already has an `environment` key, so add a line to it. `setup` has none, so create one:

```yaml
setup:
  environment:
    HTTPS_PROXY: http://proxy.example.corp:3128

tunnel-client:
  environment:
    TUNNEL_ID: ${TUNNEL_ID:?}
    HTTPS_PROXY: http://proxy.example.corp:3128
```

Two cases change this. If you deleted `setup` to use your own server certificate, edit `tunnel-client` alone. If your network has no forward proxy, skip these edits to `docker-compose.yaml` entirely.